The `cease-desist` skill of the ip-legal plugin (Anthropic's claude-for-legal repository) keeps legal citations in a draft letter as placeholders unless the user provided the cite or a research tool returned it. A placeholder looks like this:

```
[CITE: Lanham Act §32, 15 U.S.C. §1114]
```

The skill tells Claude to tag every citation with its source, using `[Westlaw]`, `[user provided]`, `[model knowledge — verify]` or `[web search — verify]`, and never to strip the tags. The letter's legal-basis part draws, as applicable, on Lanham Act §32, §43(a), 17 U.S.C. §501, state UCL or contract provisions.